**IAM actions for message batches on Claude Platform on AWS**

*Need to submit, list, cancel and delete batches. Which IAM actions?*

Each of those four operations has its own action on Claude Platform on AWS, all with the `aws-external-anthropic` service prefix:

| Operation | Route | IAM action |
| --- | --- | --- |
| Submit | `POST /v1/messages/batches` | `CreateBatchInference` |
| List | `GET /v1/messages/batches` | `ListBatchInferences` |
| Cancel | `POST /v1/messages/batches/{id}/cancel` | `CancelBatchInference` |
| Delete | `DELETE /v1/messages/batches/{id}` | `DeleteBatchInference` |

Watch the plural in `ListBatchInferences`; the other three names are singular. Cancelling and deleting are separate grants, so a role can be allowed to cancel a batch without being allowed to delete it. CloudTrail classifies all four as Data events (high-volume, data-plane operations).